# How to extract invoice fields with the Claude Python SDK

These steps use structured outputs, the Claude API feature that makes a response conform to a JSON schema supplied in the request, to pull fields out of invoice text.

**Step 1. Describe the fields as Pydantic models.** A model can contain other models, so the repeating rows of an invoice get their own class.

**Step 2. Put the invoice text in the user message.** A one-line instruction in front of it is enough, since the fields are already defined by the schema.

**Step 3. Call `client.messages.parse`.** Create an `anthropic.Anthropic()` client and pass the top-level class as `output_format`.

**Step 4. Read `response.parsed_output`.** That attribute holds the parsed result.

```python
import anthropic
from pydantic import BaseModel


class LineItem(BaseModel):
    description: str
    quantity: float
    unit_price: float


class Invoice(BaseModel):
    invoice_number: str
    date: str
    total_amount: float
    line_items: list[LineItem]
    customer_name: str


client = anthropic.Anthropic()
invoice_text = """
Invoice #12345
Date: 2024-01-15
Customer: Acme Corp
2 widgets at $150.00 each
1 setup fee at $200.00
Total: $500.00
"""

response = client.messages.parse(
    model="claude-opus-5-6",
    max_tokens=4096,
    output_format=Invoice,
    messages=[
        {"role": "user", "content": f"Extract invoice data from: {invoice_text}"}
    ],
)

print(response.parsed_output)
```

Only `Invoice` is passed to the call. `LineItem` becomes part of the schema through the annotation `line_items: list[LineItem]`, which gives each row a `description` string and two floats, `quantity` and `unit_price`. The sample text has two such rows, the widgets and the setup fee, and the four remaining fields cover the number, date, total and customer. The request names `claude-opus-5-6`, one of the models that support structured outputs.